**Decision guide: creating a segment at the end of a Common Room ROI analysis**

The roi-attribution skill, one of the skills in Common Room's partner-built plugin within Anthropic's knowledge-work-plugins repository, links rep activity to Salesforce outcomes and closes with Step 6, "Save the result as a segment". A segment here is a named list of organizations in Common Room. The step settles several questions for Claude.

**Should a segment be offered at all?** The test is whether the attribution turned up a list worth acting on. When it did, Claude offers to save it.

**Can Claude create it straight away?** No. The user is asked first, and the request displays the segment's name along with its count.

**Could the name collide with an existing segment?** Claude checks by searching for a segment of that name through `commonroom_list_objects`.

**What should the segment be called?** Its name reflects three things: the definition (the outcome and matching rules agreed with the customer), the slice (the reps, play or actions that were analyzed) and the window (the period covered).

**Which settings does creation use?** The tool is `commonroom_create_segment`. Its entityType is organization, and it is given no filter. The attributed organizations are added to the segment afterwards.

**What happens once the members are in?** Claude gives an account of the outcome. That report states what was added to the segment, and it names whatever was rejected together with the reason for the rejection.